Trusting defaults, a developer of a fleet-telemetry dashboard plans to install `cma-sandboxes` on Amazon EKS with an empty values file. This Helm chart, which Anthropic publishes for Claude Managed Agents (beta) sandboxes, fails to install unless three settings are present:

```yaml
platform: eks
egress:
  clusterCIDRs:
    - 203.0.113.10/32     # your cluster's Kubernetes API endpoint
  cmaServer:
    public: true
```

`platform` takes `gke`, `eks`, or `generic` for any other cluster. `egress.clusterCIDRs` lists your addresses that sandboxes must not reach. Private ranges are blocked by the chart already, so the list holds the others, such as the Kubernetes API endpoint. `egress.cmaServer.public: true` states that the Claude API has a public address.

In certain cases `egress.clusterIsPrivate: true` replaces `egress.clusterCIDRs`, and the chart's install guide on GitHub says when. A GKE cluster on Cloud DNS or with NodeLocal DNSCache also needs a `gke` setting.